From 150 pilot participants to thousands of users company-wide: that is the expansion Anthropic's case study describes at Advantage Solutions, a North American retail solutions provider. Marketing and communications are among the functions it has already reached, and it is set to run through the end of 2026. The product being rolled out is Claude Enterprise, Anthropic's offering for putting Claude to work across an organization.